**`user.interrupt` on a session paused at its budget**

`user.interrupt` is one of four events that a Claude Managed Agents (beta) session accepts after reaching its budget, the hard spend ceiling set at creation. When all of the session's threads are paused at the cap, the interrupt is accepted but does not appear in the event list. It stops no thread, because every thread has already paused. It can still have an effect: if the session has open workflow runs, the interrupt can pause them, just as an interrupt sent at any other time can.